**Q: Strange one: my Go check for plugins flagged with `credential-exposure` never fires anymore, and nothing throws an error. What happened?**

The value's spelling changed. In version 2.22.0 of the Anthropic Go SDK (2026-12-14), the plugin field `content_scan.reason` became an enum, a fixed set of values. Those values moved from kebab-case (hyphens) to snake_case (underscores), so `credential-exposure` became `credential_exposure`.

Code that compares the old strings stops matching and produces no error, which explains the silence you are seeing. Search your code for every comparison against `content_scan.reason` and convert each hyphenated value to its snake_case form. The change came in the same release that added plugins and plugin marketplaces outside beta.